# Troubleshooting Admin API errors for EFS customer-owned storage

This entry covers failures when you use the Admin API to activate an Amazon S3 bucket for Enterprise Frontier Safeguards (EFS, in beta) or attach it to a workspace. Activation asks Anthropic to check your setup. Attaching tells Anthropic to store a workspace's Sealed Safety Data in your bucket.

**Activation returns a 400 error and `error.details.error_code` is missing.**
This is the response when Anthropic refuses one of three values: the bucket's AWS account ID, its name or its region. There is no code to branch on, so read the error's `message`, which tells you what to do.

**The attach request failed and you don't know what state the workspace is in.**
Look at `error.details.error_code`. For the documented attach codes, such as `storage_not_attachable` and `human_review_on_with_external_storage`, the failed request changed nothing. The exception is when the `message` lists changes that were saved.

**The `message` says the workspace can't move to your own storage.**
Attaching a bucket to a workspace on Legacy Zero Data Retention (ZDR) moves that workspace to EFS. When the request fails with this message, create a new workspace with the bucket already attached.

**The attach succeeded and the status is `active`, but you can't tell whether data is flowing.**
The `active` status doesn't show that the attach is in effect, and reading the workspace back doesn't either. The evidence is new objects under `slab/` or `safeguards-data/slab/` in the bucket. If a different workspace already writes to this bucket, fresh objects tell you nothing about this attach. In that case, ask your Anthropic account team before sending real traffic.